"Does the word 'consumer' even cover what I'm paying for?" A retired engineer who uses a paid Claude subscription to help draft a family history asks this after coming across a 2024 notice about changed terms. His receipt says Claude Pro, while the notice talks about "consumer services," and he cannot tell whether the two are connected.

They are. Claude Pro is a subscription to one of Anthropic's consumer services. When Anthropic updated its Consumer Terms of Service effective May 1, 2024, it named Claude Pro as its example of such a service. The update clarified how people can pay for and manage a subscription to those consumer services if they purchased it via an app. So if the engineer bought Claude Pro through an app, the highlighted clarification concerned his subscription, and he can find the details by reading the Consumer Terms of Service in full, as Anthropic encouraged.